For weeks, DevOps engineer Bongani saw a green CI step for his team's Server Card, the JSON document that describes a remote MCP (Model Context Protocol) server. Then he noticed a typo in the step's URL. The address had been returning `404` all along.

```bash
mcp-inspector --cli --method server-card/check https://example.com/mcp/server-card
```

The MCP Inspector CLI's `server-card/check` method reads a `400`, `404`, `405`, `406` or `410` response as meaning that no card is offered, and it skips the remaining checks. Skipped checks aren't failures, so the run exits `0`. In CI, a missing card or a mistyped URL therefore passes unless the report is also checked.

Exit `15` signals only that a check failed. Bongani should fix the URL and have his step inspect the report on stdout too, to confirm that the card was found and that the checks ran.